**The label on the reply doesn't match the label that was sent**

A unit test written by Marcus asserts that each result echoes the sender label his app attached to the prompt. He assumed the value makes a round trip, and his code crashes on results where it is missing altogether.

In the TypeScript Agent SDK, `origin` on `SDKResultMessage` isn't a copy of the `origin` the app sent. It holds the `SDKMessageOrigin` that Claude Code assigned to the user message that triggered the result. When Claude Code assigned none, the field is absent. That happens, for example, on a turn started by a message with neither `origin` nor `isSynthetic`, and on results emitted before any user turn, such as startup errors.

```typescript
// inside the loop over query() messages
if (message.type === "result") {
  console.log(message.origin?.kind ?? "no origin assigned");
}
```

Marcus should drop the equality assertion and treat `origin` as optional.